`client.beta.messages.toolRunner({ ...runner.params })` builds a fresh beta tool runner in the Claude TypeScript SDK from an existing runner's parameters. It serves as the retry step when streamed tool-input JSON cannot be parsed at all and the `for await` loop rejects. Surround the loop with try/catch, let `Anthropic.APIError` propagate, and cap consecutive failures. Below, `client` is an `Anthropic` instance and `runner` was declared with `let` and `stream: true`.

```typescript
for (let attempt = 0; ; attempt++) {
  try {
    for await (const messageStream of runner) {
      await messageStream.finalMessage();
      attempt = 0; // check stop_reason here as well
    }
    break;
  } catch (err) {
    if (err instanceof Anthropic.APIError || attempt >= 2) throw err;
    runner = client.beta.messages.toolRunner({ ...runner.params });
  }
}
```